**Q: To mount the agent identity key under Docker Compose for self-hosted Claude Managed Agents, do I append it to `x-server-mounts`?**

No, the setup swaps volume definitions instead. If the archive has a `compose` directory, begin by moving the key's directory there:

```bash
mv agent-identity compose/agent-identity
```

Next, open `docker-compose.yml` and find the `cma-server` service. Delete its `volumes: *server_mounts` line, then uncomment the `volumes:` block just below it. After that change, the `cma-server` service no longer reads the `x-server-mounts` list. Any edit you made to that list therefore has to be made again in the uncommented block, or the service won't see it.